**Smart Reports events keep mentioning a "delegate". Who is that, and can they do anything besides run a report?**

In the Smart Reports activities of the Compliance API (`GET /v1/compliance/activities`), a delegate is a member whom the organization allowed to run reports on a limited scope. The delegate who ran a particular Smart Report can take several actions on it, as an organization admin can: archive it, rename it, permanently delete it once it is archived, change who it is shared with, and submit feedback on it. The matching activity types are `claude_insights_report_archived`, `claude_insights_report_renamed`, `claude_insights_report_deleted`, `claude_insights_report_sharing_updated` and `claude_insights_report_feedback_submitted`. Any of these events can come from someone who isn't an admin.